A user on macOS, Linux or Windows who plugs in an M5Stack or ESP32 board, or who asks to have such a board flashed, provisioned or reset, is in the situation that one skill of the cwc-makers plugin was written for. All three operating systems are supported by its workflow. Saying "m5-onboard go" is another listed trigger, and that phrase contains the skill's name: m5-onboard.